**Why a customer's bucket can't be selected for a workspace yet**

A customer's bucket stays unselectable for workspaces in the Claude Console until it passes a test. Run that test after the customer confirms that their setup has been run, allowing 10 extra minutes for a Google Cloud Storage bucket. Admin API users instead activate the bucket, the same way as their organization's own. In the Console flow for Enterprise Frontier Safeguards (EFS) on Claude Platform, the button is **Test setup**, preceded by **Finish setup** beside the bucket if the dialog box was closed.